**Before I write a cleanup job that dedupes my agent's memory store against old transcripts, does Claude Managed Agents offer something like this already?**

It does, under the name Dreams. Released as a research preview on May 6, 2026, a dream reads an existing memory store alongside past session transcripts and produces a reorganized output memory store. In that output, duplicates are merged, stale entries are replaced, and new insights are surfaced, so it goes beyond the deduplication you were planning. Two conditions applied at release: you had to request access at https://claude.com/form/claude-managed-agents, and the dream endpoints were gated by the `dreaming-2026-04-21` beta header.